`model`, `system` and `tools` are properties of the agent object in Claude Managed Agents, set when the agent is created. A session may override them by using the `agent_with_overrides` form of its `agent` parameter, and the override holds for that session only. This Python example sets all three on an agent:

```python
agent = client.beta.agents.create(
    name="Code Reviewer",
    model="claude-opus-5-6",
    system="You are a senior code reviewer.",
    tools=[
        {
            "type": "agent_toolset_20260401",
            "default_config": {"permission_policy": {"type": "auto"}},
            "configs": [
                {"name": "web_fetch", "enabled": False},
                {"name": "web_search", "enabled": False},
            ],
        },
    ],
)
```